Long-form prose from Claude Sonnet 5 might differ in style from what an earlier model produced, as can happen with any new model. A product on the Claude API that depends on a particular voice should test its style prompts again, using Claude Sonnet 5's output as the new baseline. Where the voice is warmer or more conversational, this addition helps:

```text
Use a warm, collaborative tone. Acknowledge the user's framing before answering.
```